**Forum answer: "My TypeScript agent breaks as soon as it falls back"**

> I run a streaming agent on short-lived workers with the Claude TypeScript SDK, its tool runner, and `betaRefusalFallbackMiddleware()`. Retries fail with `thread_fingerprint_mismatch`, and each new worker goes back to the model that refused. What am I missing?

These are separate problems, and a third one is waiting behind them. All of this concerns client-side refusal fallback, which is in beta.

**The mismatch error.** A message thread is tied to one model. When the middleware retries a refusal, it swaps `model` but leaves `thread` in place, so the retry of a continue request fails. You may never have typed `thread`, because the tool runner uses a thread by default. Turn the thread off in the runner, and omit `thread` from any requests you build yourself.

**Workers returning to the first model.** The middleware remembers a handover through a state object. Make one with `new BetaFallbackState()` for each conversation and pass it in the `fallbackState` request option. It holds the position of the entry that took over, and later requests with that state start there. A wider scope works too, if those requests should move together.

That object is in memory and ends with the worker. Read its `index`, store the value beside the conversation, and set it on a fresh state in the next worker.

**The history you send next.** TypeScript's middleware takes out `fallback` blocks and nothing else, just as Python's and Ruby's do. After a fallback partway through a stream, edit that turn yourself. Ahead of the last `fallback` block, leave out thinking blocks, `connector_text`, every `tool_use`, and each `server_tool_use` lacking a result.